Misplaced fields in a hook's JSON output are ignored by Claude Code without an error, so identifying them calls for the debug log. A typical case is `additionalContext` or `permissionDecision` sitting at the top level when it should be nested in `hookSpecificOutput`. Launch Claude Code using `claude --debug`, and find out which fields were skipped by searching the log for `Hook JSON output had unrecognized keys`.